# Service accounts and permission in the Anthropic Terraform provider

On the Claude API, a service account is an identity and nothing more. Its abilities come from two places: the workspaces it is a member of and the federation rules that target it. A federation rule is the Workload Identity Federation object that lets a workload's identity token be exchanged for an access token acting as the account.

The access token's power is the overlap of two settings. One is the rule's `oauth_scope`. The other is `organization_role`, an optional argument of `anthropic_service_account` that sets the account's role in the organization and defaults to `developer`.

Managing organization resources through a federation profile therefore takes both halves. The rule has to grant `org:admin`, and the targeted account has to have `admin` as its `organization_role`. An `org:admin` rule aimed at a `developer` account falls short. Create the `org:admin` rule in the Claude Console. The Console is also where you change a GitHub Actions issuer once it backs such a rule. If that issuer already exists, Terraform should import it as an `anthropic_federation_issuer` under its current `name` and not create a duplicate.

The link between rule and account also affects renames. A new `name` causes Terraform to replace the account, and the old account cannot be archived while a rule still targets it. Creating the replacement first avoids the conflict:

```hcl
resource "anthropic_service_account" "ci" {
  name = "research-ci"

  lifecycle {
    create_before_destroy = true
  }
}
```